**Polling one project by recent activity**

*I want only one project's recently active cloud sessions, so I sent `project_ids[]` plus `order_by=updated_at` to the Compliance API. It failed. What combinations are legal?*

On the remote session list for Claude Enterprise (`GET /v1/compliance/apps/sessions/remote`), activity ordering accepts the `updated_at.*` bounds and `organization_ids[]`, and nothing else. Adding `project_ids[]`, `user_ids[]` or a `created_at` range produces a 400. The reverse mistake also produces a 400: `updated_at.*` filters are valid only alongside `order_by=updated_at`.

Two more constraints apply. The `updated_at.gte` or `updated_at.gt` value on the first page has to be no more than 30 days in the past, and requests in this order have a rate limit of their own.